**Q: What's the order of calls to show my own camera in a Zoom Video SDK web session?**

The Zoom plugin for Claude lays out the sequence in its video-rendering guide. Create a client with `ZoomVideo.createClient()` and make sure you have joined the session first. Then get the media stream, start capturing, look up your own user, and attach the video:

```javascript
import ZoomVideo, { VideoQuality } from '@zoom/videosdk';

const client = ZoomVideo.createClient();
let stream;

async function startOwnVideo() {
  // Ensure you're joined first
  stream = client.getMediaStream();
  await stream.startVideo();
  const currentUser = client.getCurrentUserInfo();
  const videoElement = await stream.attachVideo(
    currentUser.userId,
    VideoQuality.Video_360P
  );
  document.getElementById('my-video-container').appendChild(videoElement);
}
```

`startVideo()` begins the capture, `getCurrentUserInfo()` supplies the `userId`, and `attachVideo()` returns the element that the last line places on the page. Both stream calls are awaited.